**Q: Total beginner with containers here. What are the steps to try Claude Code in Anthropic's example dev container?**

A dev container is an isolated environment that runs as a Docker container your editor connects to. To run the Claude Code reference one:

1. Install VS Code and the Dev Containers extension.
2. Clone the `anthropics/claude-code` repository from GitHub and open it in VS Code.
3. Click **Reopen in Container** when the prompt appears. You can also run **Dev Containers: Reopen in Container** from the Command Palette.
4. Wait for the container to finish building, then open a terminal with `` Ctrl+` ``.
5. Run `claude` to sign in and begin your first session.

That terminal runs inside the container, so the commands Claude executes stay there and not on your host machine.